**Q: Do I have to use Claude for the "AI Fluency for creative work" course? I already use a different assistant.**

You can keep the assistant you have. The Claude Academy course "AI Fluency for creative work" recommends that learners have access to an AI tool so they can practice hands-on, but it doesn't tie you to a particular one. The examples you'll see in the course use Claude.ai, and any AI assistant will work for your own practice, including the one you already use.